An escape-room chain uses an agent to draft puzzles, one conversation per room concept. The developer assumes that last year's abandoned concepts have expired on their own, until a row count shows that all of them are still there.

In self-hosted Claude Managed Agents, each conversation is a session, and the server doesn't delete a session because of its age. Archiving makes no difference. A session and its history remain in your database until you delete the session through the API.

A scheduled cleanup job that deletes old sessions through the API solves his problem, with two details to allow for. The server can refuse a delete while the session is running, so the job should expect refusals and try those sessions later. After a successful delete, the session and its history are gone from the database, but the server keeps the session's ID.